**Where issue links go on GitHub and GitHub Enterprise**

Omar administers his company's GitHub Enterprise server. Developers ask him whether issue numbers they click in Claude Code will open on the internal server or on the public site, and he wants to give them the exact address.

Claude Code's issue reference links follow the host of the repository identified from the git remote. When that host is github.com or a GitHub Enterprise host, `owner/repo#123` links to:

```
https://<host>/owner/repo/issues/123
```

Here `<host>` is the host in the developer's remote. With a remote on `git.example.com`, a GitHub Enterprise server, `payments/api#42` opens `https://git.example.com/payments/api/issues/42`. With a github.com remote, the same text opens `https://github.com/payments/api/issues/42`. Omar should add that the terminal needs hyperlink support and that only the two-part form, outside code formatting, is linked.